A new team lead, Grace, drafts review comments on a pull request to the Anthropic SDK for Java. Her list has three small items: a test annotation that differs from the testing guide, a warning printed regardless of logging settings, and a helper that ignores the client's configured JSON mapper. She checks whether to post them.

She drops all three, because the repository's own rules in REVIEW.md of anthropics/anthropic-sdk-java name exactly these as things not to report. The first is a test that uses `@Isolated` where the Tests section of `CLAUDE.md` asks for a `@ResourceLock`; other `CLAUDE.md` violations are still Important. The second is a warning on `System.err` that does not check the log level. The third is a helper that uses the default `jsonMapper()`, not the client's `jsonMapper` option.